Imagine a multiagent Claude Managed Agents session in which one thread has paused because the budget cap was reached, while another is blocked until the client approves a tool call. The approval can be sent as usual, because resolving a pending tool ask causes no model request. What the client sees at the session level reflects the waiting ask rather than the cap: the `stop_reason` is `requires_action`, not `budget_reached`, even though a thread is held at the budget.